An observability engineer, Aisha, has already switched on prompt logging for Claude Code. In her log store, though, the field where the prompt wording belongs has turned into an object with only an ID inside.

The cause is how her backend treats dots. Claude Code's OpenTelemetry events include both `prompt` (the content) and `prompt.id` (a correlation identifier). A backend that stores dotted attribute names as nested objects reads `prompt.id` as `id` inside an object named `prompt`, and it can lose the prompt string.

For such backends, the `claude_code.user_prompt` event offers `prompt_text`, which holds the same value as `prompt`. Aisha points her queries at `prompt_text`. It requires Claude Code v2.1.287 or later and is redacted under the same gate, so this setting must stay on:

```bash
export OTEL_LOG_USER_PROMPTS=1
```